**If I set a short timeout in the Anthropic Python SDK and Claude is still working when it expires, I get back whatever was written so far, right?**

No. For a non-streaming request, latency that exceeds the configured `timeout` makes the client end the connection and retry, without having received a response. That attempt leaves you with nothing to read.

Suppose you create the client with `Anthropic(timeout=20.0)` and send a request that needs longer than 20 seconds. The SDK closes the connection and tries again, up to two retries by default. Choose a `timeout` that covers the latency you expect, or consider the streaming Messages API for requests that run long.